Adding a text block after your tool results is normally allowed on the Claude API, but it ends the turn early when the same assistant turn left a server tool call unresolved. For a server tool Claude called directly, the request then fails with a 400 error naming that tool. The correct reply carries only `tool_result` blocks for the client `tool_use` calls and reuses the same `tools` array. A directly called server tool then runs during that request, so the following response begins with the result for the pending `server_tool_use` block.